**Slash commands in Claude Code**

In Claude Code, a slash command is a prompt that is used often enough to be worth saving. It is written as a Markdown file, and Claude executes it when someone invokes the command during an interactive session.

Each command file has the `.md` extension, and its filename supplies the command's name. A `.claude/commands/` folder that holds `review.md`, `test.md` and `deploy.md` therefore defines three commands: `/review`, `/test` and `/deploy`. The simplest file contains nothing but the prompt:

```markdown
Review this code for security vulnerabilities including:

- SQL injection
- XSS attacks
- Authentication bypass
- Insecure data handling
```

A basic command like this one works without frontmatter. When configuration is wanted, the author adds YAML frontmatter, a block of settings placed between two `---` lines at the top of the file. Settings such as `description`, `allowed-tools` and `model` go there.

The command-development skill, part of the plugin-dev plugin in Anthropic's claude-plugins-official repository on GitHub, names four things that commands provide. Reusability means that a prompt is defined once and then used repeatedly. Consistency comes from standardizing common workflows. Sharing refers to distributing a command across a team or across projects. Efficiency is quick access to complex prompts, as when the short name `/review` stands in for the whole list of checks above.